A user's existing access determines which meeting notes Claude can see when it is connected to Granola, the AI notepad for meetings. If the user can already access a note in Granola, it falls within what Claude may see, and if the user cannot access it, Claude does not see it either. This rule is stated in the Claude Marketplace listing for the Granola plugin, next to the separate requirement of a Business or Enterprise plan for transcripts and full meeting history.